# Three session-level numbers and how they relate to threads

A Claude Managed Agents session (beta, `managed-agents-2026-04-01`) contains threads, one event stream per working agent. Status, cost and thread count each exist at the session level, and each relates to the individual threads by a different rule.

## Status: derived from the threads

A thread's `status` is `running`, `idle`, `rescheduling` or `terminated`. The session aggregates these values, and any one thread in `running` puts `session.status` at `running`. Picture a coordinator with six subagents, five of them `idle` and one still reading files: the session is `running`.

## Cost: not the sum of the threads

The temptation is to treat cost the same way and add up each thread's `usage.list_cost`. That total will not match the session's, for two reasons. The session figure includes session running time, which the thread figures lack, and every figure is rounded independently. When a report needs one cost for the session, take the session-level `usage.list_cost`, which is authoritative.

## Count: only some threads are counted

A session holds at most 25 child threads. An idle child keeps its place until it is archived, so all six subagents above count although only one is active. Two kinds of thread are exempt: advisor threads (mid-turn consultations) and the threads of a dynamic workflow run (many-piece work started by the agent). A thread list longer than 25 entries is therefore possible.

Workflow runs answer to separate limits. Today a run may have 64 threads working at once, a number the API doesn't promise, and 1,000 threads over its life, which should not be treated as a hard ceiling.